**I run operations at a mid-sized law firm and someone forwarded me Anthropic's "Claude for the legal industry" guide. What's actually in it?**

Anthropic's guide "Claude for the legal industry," published on claude.com, does three things. It walks through each product, it offers customer examples drawn from across the legal industry, and it shares tips on how to roll out Claude inside an organization. The listed reading time is 32 minutes. For someone in an operations role, the rollout tips address the practical question of introducing Claude within a firm or legal department, while the customer examples show cases from elsewhere in the industry.